Anthropic's tool lineup for the Claude API has twelve entries, split evenly by execution.

- **Server tools**, which run on Anthropic's infrastructure: web search, web fetch, code execution, advisor, tool search and the MCP connector.
- **Client tools**, whose schema comes from Anthropic while your application executes them: memory, bash, text editor, computer use, browser use and wait.

Code execution and bash land on opposite sides of this split, with code execution on the server side and bash on the client side.